**Do I have to install Python and git myself before my Managed Agents agent can work in a cloud sandbox?**

No. In Claude Managed Agents (beta), a cloud sandbox is an isolated Linux container that runs on Anthropic-managed infrastructure, and it arrives with programming languages, databases, and utilities already installed. Your agent can start using tools such as Python and `git` right away, with no setup step.

That pre-installed toolset is specific to environments of the `cloud` kind. A self-hosted sandbox is different: it runs on your own infrastructure and contains whatever your worker provides. If you move an agent from a `cloud` environment to a self-hosted one, don't assume the same software will be present, because the contents depend on what you supply.